**Q: I've built a few agents before, and I'm curious about the Claude Agent SDK research agent from Anthropic's claude-cookbooks repo. What actually happens between my question going in and the reply coming back?**

The communication flow diagram in `claude_agent_sdk/research_agent/architecture_diagram.md` has three participants: User, Agent and Tools. It begins when the user sends the agent a query. The agent then enters a loop labeled "Until Complete". On each pass it thinks, sends a search or read request to its tools, and receives their results:

```mermaid
sequenceDiagram
    User->>Agent: Query

    loop Until Complete
        Agent->>Agent: Think
        Agent->>Tools: Search/Read
        Tools-->>Agent: Results
    end

    Agent-->>User: Answer
```

Tool results go back to the agent rather than to you. Once the task is complete and the loop ends, the agent returns its answer to the user.